# Worked example: will the parts catalog fit in one Claude Haiku 5.5 request?

A distributor extracts part numbers and dimensions from supplier catalogs, thousands of them a week, and wants results quickly. Extraction at high volume with tight latency is one of the jobs Claude Haiku 5.5 is built for, alongside classification, routing, and subagent tasks.

**Input size.** The largest catalog measured 180,000 tokens on Claude Haiku 4.5, close to that model's 200k context window. Claude Haiku 5.5 uses the newer tokenizer that it shares with Claude 4.7 and later models, which turns the same text into approximately 30 percent more tokens. A first estimate is 180,000 × 1.3, or about 234,000 tokens. The real increase depends on the content, so the team recounts the prompt instead of trusting the multiplier.

**Does it fit?** Yes. The context window of Claude Haiku 5.5 is 1M tokens, and no code change is needed to use it. The team still checks long context pricing, because long prompts are billed at higher prices.

**Output size.** The job sets `max_tokens` to a figure chosen for Claude Haiku 4.5, whose maximum was 64k. That figure remains valid, and Claude Haiku 5.5 allows up to 128k. The limit now has to cover thinking tokens as well as the extracted list. If it is too small, the response can stop after a `thinking` block with no text at all, so the team revisits the value.

**Follow-up turns.** When an operator asks a second and third question about the same catalog, input grows for another reason: Claude Haiku 5.5 keeps thinking blocks from all earlier assistant turns in context and counts them as input tokens. The cost estimate gets a separate line for that.